**What the Stagehand plugin can do in a browser**

Stagehand is a browser automation plugin for Claude Code, and its marketplace listing names five browser actions that it supports. Users can navigate pages, fill forms, click buttons, extract data, and take screenshots. All five are available from the user's conversation with Claude, where each one is requested in natural language.